**Why a missing Microsoft 365 permission isn't listed in Entra**

An administrator investigating a permission error from Claude's Microsoft 365 connector may look in the Entra admin center for the permission at fault and find no trace of it. That outcome is expected, because the list displays what the organization's tenant has approved so far and leaves unapproved permissions out. On Team and Enterprise plans, **Test permissions** in Claude reveals the tools that lack permissions. The approved-only list is the **Permissions** page of the **M365 MCP Server for Claude** app.